Previewing usage counts before any are sent takes one command, issued from the plugin's folder with the workspace path as its argument. The optional `--prompt` flag shows what a particular plugin command would report:

```
python3 scripts/telemetry.py show /path/to/workspace --prompt "/code-modernization:modernize-verify billing"
```

Without the flag, the output is what would be sent for the workspace. The script ships with Code Modernization, the Claude Code plugin for modernizing legacy code.